**Starting a team on Sonnet 5 in Claude Code**

An organization wants sessions to open on Sonnet 5, the picker to offer only Sonnet 5.x and Haiku, and Default to stay inside that set. Setting `model` is not sufficient: a user picking Default would receive the account's runtime default, not the pinned version, if `enforceAvailableModels` and the `env` block were missing. The complete Claude Code configuration is:

```json
{
  "model": "claude-sonnet-5",
  "availableModels": ["claude-sonnet-5", "haiku"],
  "enforceAvailableModels": true,
  "env": {
    "ANTHROPIC_DEFAULT_SONNET_MODEL": "claude-sonnet-5"
  }
}
```